# A small calculator for mixed-TTL cache billing on the Claude API

A Claude API request may combine 1-hour and 5-minute `cache_control` breakpoints, with 1-hour ones first. Its cached prefix is billed in three parts, bounded by `A` (last cache hit, 0 if none), `B` (last 1-hour breakpoint after `A`, otherwise equal to `A`) and `C` (last breakpoint). This plain Python helper, which calls no API, reproduces the arithmetic:

```python
def segments(breakpoints):
    # each item: (token position, ttl, hit)
    a = max((p for p, _, hit in breakpoints if hit), default=0)
    b = max((p for p, ttl, _ in breakpoints if ttl == "1h" and p > a), default=a)
    c = breakpoints[-1][0]
    return {"read": a, "write_1h": b - a, "write_5m": c - b}
```

It leaves out one exception: a hit on an entry cached with a 5-minute TTL is not counted as `A` if a 1-hour block after it misses.

The token positions below are invented for illustration.

**Only the first breakpoint hits.** Take 1-hour breakpoints at 6,000 (hit), 9,000, 12,000 and 15,000 (misses), then a 5-minute miss at 17,000. The result is 6,000 read tokens, 9,000 1-hour write tokens and 2,000 5-minute write tokens.

**Nothing hits.** With the same positions all missing, `A` is 0. No reads are billed; the prefix becomes 15,000 tokens of 1-hour writes plus 2,000 tokens of 5-minute writes.

**A 1-hour miss, then a 5-minute hit.** Place a missing 1-hour breakpoint at 6,000 and a hitting 5-minute breakpoint at 17,000. `A` is 17,000, no 1-hour block follows it, and `C` is the same breakpoint. All 17,000 tokens are reads, and no write is charged.

In every case, a `B` or `C` that sits past `A` is necessarily a miss.